For crafting production-grade WordPress sites and applications with Claude, the Claude plugin marketplace on claude.com carries a plugin devoted to that work. Its listing says the coverage begins with themes and plugins and extends to commerce and deployment. The name under which it appears in the marketplace is Build with WordPress.